**Reproducing a 2024 experiment that ran on `claude-1.2`**

*Grad student here. I'd love to rerun an old benchmark on the Claude API with the original model. Failing that, what's the official stand-in?*

The original model can't be called on the Claude API. Anthropic told developers on September 4, 2024, that the Claude 1 versions would retire, and `claude-1.0`, `claude-1.1`, `claude-1.2` and `claude-1.3` were all retired on November 6, 2024. A retired model is no longer available, so a Messages API request to one returns a 404 `not_found_error`.

The listed recommended replacement for each of those four versions is `claude-haiku-4-5-20251001`. It is a different model from `claude-1.2`, so label the new results with the model ID you actually ran.